To learn whether reasoning improves its subject tags, a library cataloguing team runs a split test. One arm asks the model to reason, and the control arm says nothing about it. The design worked on Claude Opus 4.7, and a developer is about to rerun it unchanged on Claude Opus 5.

The rerun would compare two identical setups. On Claude Opus 5, thinking is on by default: a Claude API request that omits `thinking` runs adaptive thinking, exactly as if it sent `"thinking": {"type": "adaptive"}`. On Claude Opus 4.8 and Claude Opus 4.7, omitting the field meant no thinking.

A true control arm on Claude Opus 5 must send `"thinking": {"type": "disabled"}` in the Messages API body. Claude Opus 5 accepts that only when `output_config.effort` is `high` or lower; with `xhigh` or `max` the request returns a 400.